A kidney researcher pools single-cell data from several patients and notices that cells group by patient instead of by cell type. He wonders whether something went wrong in his experiment.

What he sees is consistent with a batch effect, which single-cell datasets often have. The scvi-tools skill in Anthropic's bio-research plugin (repository anthropics/knowledge-work-plugins) lists four origins in its reference `scrna_integration.md`: different donors or patients, different experimental batches, different technologies such as 10x v2 versus v3, and different studies.

The reference handles these effects with two models, scVI and scANVI. Both learn a shared latent space, a common representation of cells from all the datasets. In that space batch effects are removed while biological variation is preserved. The researcher would record each cell's batch, train scVI or scANVI, and then cluster and plot on the learned representation.